Wen reviews service definitions before they reach production. A teammate has sent a bare-bones systemd file for running Claude Code sessions on Ubuntu VMs, with no restrictions on the process, and Wen wants a reference to compare it with.

The example `claude-runner.service` unit for a Claude Code self-hosted runner, used with the self-hosted Agent Proxy (public beta) on Debian or Ubuntu on x86-64, includes these hardening and shutdown lines in its `[Service]` block:

```ini
NoNewPrivileges=yes
CapabilityBoundingSet=
RestrictAddressFamilies=AF_UNIX AF_INET AF_INET6 AF_NETLINK
SystemCallFilter=~@keyring io_uring_setup io_uring_enter io_uring_register
SystemCallErrorNumber=EPERM
SystemCallArchitectures=native
TemporaryFileSystem=/run:ro
PrivateTmp=yes
KillMode=mixed
TimeoutStopSec=90
```

`CapabilityBoundingSet=` is left empty in the example, so Wen shouldn't flag it as unfinished. The value to reconsider is `TimeoutStopSec=90`: it should be sized according to the runner's shutdown timing rather than copied unchanged. The same unit also runs the process as `User=claude` and `Group=claude`.